**Glossary: the vocabulary of Claude Tag proxy rule events**

These terms appear in the Activity Feed events `ccr_agent_proxy_rule_created` and `ccr_agent_proxy_rule_updated`. The feed records them while the Compliance API is on, for changes made in claude.ai or through the Claude Tag API (beta, Claude Enterprise organizations only).

**Proxy rule.** This is the event-name term for either a domain entry or the hosts and paths that get a Bundle credential. Adding a credential therefore records a rule event too, and a credential's rule events carry the same fields as a domain entry's.

**`hosts`.** The field lists the hosts that the entry covers.

**`ports` and `methods`.** These hold the entry's ports and methods. An empty value is the broadest one: empty `ports` means that every port matches, and empty `methods` means that every method matches. The reading breaks down for an organization that uses a customer-managed encryption key or couldn't be checked for one. Its events keep their IDs, but fields such as `hosts` and `methods` arrive empty no matter what was changed.

**`hosts_truncated` and `ports_truncated`.** Each flag is `true` when the matching list was long and got cut. A reader who sees `true` should treat that list as partial.

**`path_pattern_count`.** The field gives the number of path patterns. The patterns' text never appears in a rule event.

**`action`.** One of three values tells which kind of entry the event describes:

| Value | Kind of entry |
| --- | --- |
| `allow` | An allow entry |
| `deny` | A block entry |
| `require_approval` | An entry that requires approval |

Together, these seven fields describe the entry as it is after the change.